**Q: How long did Vambe's Claude rollout take?**

Three weeks in total. The Claude Platform case study on Vambe gives two milestones: the company had Claude running in production within two weeks, and the span from decision to full deployment was three weeks. Vambe is a Chilean startup whose platform automates sales conversations, qualifies leads and completes transactions within WhatsApp and Instagram for mid-sized Latin American businesses. These figures describe Vambe's own adoption of Claude. They are separate from the time Vambe takes to onboard its customers, which the case study reports as falling from seven days to three days.